**Three ways forward when the recap is missing**

A tabletop campaign organizer keeps months of session notes in one Claude API message thread with threshold compaction (beta, `compact_20260112` edit). One evening the response holds a `compaction` block whose `content` is `null`, so there is no summary to start a new thread from.

The developer has three options:

1. Send the same request again. A continue request keeps the same `previous_message_id`. The API makes another summary call, which might fail again, for example when the request has `tools`.
2. Write the summary in the app's own code path. With async tools, this option is off limits while a tool call is running.
3. Send the full conversation without `thread`. That request accepts `instructions`, which the thread form of the edit doesn't.

When `stop_reason` is `"refusal"`, safeguards blocked the summary and the same request might be refused again, so options 2 and 3 are preferable.